The search index for an aquarium shop's fish-care assistant won't be ready for a month, but the interface developer wants to build the reference markers now, against real responses.

Placing `search_result` blocks directly in a user message of the Messages API is useful for exactly this kind of testing and development. A search result block is text with a `source` and `title` that `claude-opus-5-6` can cite. She can write a fixture by hand and send it beside a question, with no tool involved:

```json
{
  "type": "search_result",
  "source": "kb://test-betta",
  "title": "Betta Care Sheet",
  "content": [{ "type": "text", "text": "Keep bettas in a heated, filtered tank." }],
  "citations": { "enabled": true }
}
```

Any stable string works as `source`. Claude includes citations regardless of how results are provided, so the rendering work carries over when a retrieval tool later supplies them. Managed Agents differs, accepting these blocks only in tool results.